`sources.reply_mode` is a nested schema on the `anthropic_beta_claude_tag_slack_channel` resource of the Anthropic Terraform provider, the resource that represents a Slack channel set up for Claude Tag. It holds six read-only nested attributes: `default`, `slack_channel`, `slack_default`, `slack_grid_channel`, `slack_parent_channel` and `slack_workspace`. Two of them, `default` and `slack_default`, have nested schemas that list no fields. The provider is in public beta, so breaking changes are possible.